A web-hosted image, font, or script may be missing while a design or deck is viewed in Claude Desktop on third-party (3P), yet load once the exported HTML file is opened in a browser. Clicking a link sends the user to their web browser from version 18.57950.0. From version 20.10192.0 there is an exception: a link that points to another design or deck of the same user stays in Claude Desktop. These are the web content rules for Design and Slides.